**Q: Some Claude Messages API examples use a plain string for `content`, and others use a list with `type` and `text`. Which one is correct?**

Both are. An input message's `content` can be either a single string or an array of content blocks, where each block has a specific `type`. A string is shorthand for an array holding one block of type `"text"`, so these two messages are equivalent:

```json
{"role": "user", "content": "Hello, Claude"}
```

```json
{"role": "user", "content": [{"type": "text", "text": "Hello, Claude"}]}
```

The same holds for the `messages` inside each request's `params` on the beta Message Batches endpoint, `POST /v1/messages/batches`. The string form is shorter for one piece of text, and the array form lets a message hold several blocks.